A valuation associate at a firm that owns stakes in unlisted companies has a committee meeting coming up. The members will want evidence and a written rationale for the values under discussion, and pulling that material together usually falls to him.

Anthropic's guide "The AI investment firm" assigns this assembly work to agents. For private holdings, agents put together the valuation support pack, which includes comparables and a memo. The pack is prepared for the valuation committee.

In the guide, this task belongs to a wider use case, checking the fund administrator's net asset value (NAV). In the same use case, code reconciles positions, prices, accruals, and fees against the administrator's NAV, and agents propose a root cause for each break, meaning each mismatch that the reconciliation finds.